**Worked example: a second workspace on an existing CMEK key**

A team on Claude Platform on AWS already has one workspace attached to a customer-managed encryption key (CMEK) in AWS KMS. Their key policy lists workspaces by compartment ID in its `StringEquals` entry. They now want a new workspace on the same key.

First they create the workspace with no key, because its compartment ID and ARN only exist once it has been created. Next they edit the key policy so the entry holds both IDs:

```json
"StringEquals": {
  "kms:EncryptionContext:anthropic:compartment_uuid": [
    "<EXISTING_COMPARTMENT_UUID>",
    "<NEW_COMPARTMENT_UUID>"
  ]
}
```

Had the policy used `aws:SourceArn` arrays of workspace ARNs, the new workspace's ARN would go into each of them too.

An admin then signs in to the Claude Console through AWS. Scripting against the endpoints in the IAM actions documentation is the alternative. At the top of the Data retention page she selects the new workspace, chooses the key under **Encryption key**, and clicks **Save**. She ticks the box confirming that she has read the CMEK documentation, clicks **Confirm**, and sees **Workspace settings updated.**

During the attach, the key was checked with a single encrypt call and a single decrypt call, which is where a policy mistake would have shown up. The attach also enabled Access Transparency for the new workspace, unless it was on already, and it cannot be disabled.